# Troubleshooting: listed sessions on Amazon Bedrock look incomplete

**Applies to:** the beta Managed Agents endpoint List Sessions on Amazon Bedrock, called as a GET request to `https://bedrock.$AWS_REGION.amazonaws.com/anthropic/v1/sessions`, with the AWS region filled into the hostname.

**Symptom: `agent` shows almost nothing.** A listed session has an `id` that starts with `sesn_` and an `agent` value such as `{"id": "agent_011CZkYpogX7uDKUyvBTophP", "version": 1}`. This is the expected form. A list item names the agent and the version that the session was created from, and nothing more. Retrieve the session to read its copy of the agent.

**Symptom: a `resources` entry has only three keys.** The list reports memory stores attached to a session as a type tag and two IDs:

```json
{
  "id": "sesrsc_011CZkZB2nPq8yVxKdE4wQ1a",
  "memory_store_id": "memstore_01Wf3kQ8tZxB2mVr7HcJ4aNd",
  "type": "memory_store"
}
```

The `sesrsc_` value identifies the resource on the session, and the `memstore_` value identifies the memory store that is attached. The resource's other fields are available by retrieving the session.

**Symptom: `resources` is empty although the session has resources.** A list shows memory store resources only. A session whose resources are all of other kinds comes back with an empty array, and retrieving it shows every resource in full.

**Symptom: `usage` has just two counters.** In a list, cumulative token usage is limited to `input_tokens` and `output_tokens`, for example `{"input_tokens": 0, "output_tokens": 0}`. The whole `usage` value can also be null, and each counter is optional, so parsing code should allow for both cases.